After a year on the Claude API, a solar-installer scheduling tool may move to Claude Platform on AWS or to Claude Models on Google Cloud (Anthropic managed). Its developer relies on timelines that show why a quote request failed or a crew-planning agent ran long, and she fears a move would cover only half of that.

Those timelines are OpenTelemetry traces, records of a request broken into steps called spans. The quotes use the Messages API, and crew planning uses Managed Agents.

Neither destination narrows the list of traceable APIs. Claude Platform on AWS and Claude Models on Google Cloud (Anthropic managed) have the same OpenTelemetry API support as the Claude API: the Messages API and Managed Agents are both available, on all models. She should confirm the exact platform name, since Amazon Bedrock and the Google managed option list the Messages API alone.